**Design note: adding managed settings where users run Claude Code through Claude Desktop**

*Context.* Users work in Claude Desktop's **Code** tab and in the terminal. Their shell commands run under Claude Code's Bash sandbox, which by default hides common credential locations from sandboxed commands (macOS, Linux, and WSL2; v2.1.341 or later). An administrator plans to add managed settings.

*Risk 1: losing the sandbox.* Desktop passes a policy to Claude Code. Unless the highest-priority managed source sets `parentSettingsBehavior` to `"merge"`, Claude Code can drop that policy. Where Desktop was the only thing turning the sandbox on, dropping the policy turns the sandbox off. Check when Claude Code applies Desktop's policy before adding any managed settings.

*Risk 2: losing WSL.* On Windows, creating a managed settings file takes WSL sessions away from users until the administrator allows them.

*Risk 3: assuming the preset is enough.* Setting `sandbox.credentials.preset` to `"standard"` doesn't guarantee hiding in Desktop, because some **Code** tab sessions still let sandboxed commands read the default-hidden locations. The set of sessions that hide them can change.

*Decisions.*

- Set `parentSettingsBehavior` to `"merge"` in the highest-priority managed source.
- Allow WSL sessions when the Windows managed settings file is created.
- Have users configure every location that matters explicitly, in `~/.claude/settings.json` on the machine running the session, which governs both Desktop and terminal sessions. A `deny` entry in `sandbox.credentials.files` hides a path such as `~/.claude/.credentials.json` or `~/.aws`. An exact path in `sandbox.filesystem.allowRead` makes a default-hidden location readable.
- If the organization restricts `allowRead` to managed settings, expect those requests to come to the administrator, who has to add the entries.